**Forced runner exits in containers and under systemd**

The Kubernetes and Docker Compose recipes for Claude Code self-hosted environments run the runner as the container's PID 1, so the container ends when the runner exits. Under systemd's default `KillMode=control-group`, the cgroup-wide kill reaches a running `post-session` hook as well. In both setups, treat a forced runner exit as fatal to that hook, and rely on the grace period, the time the host waits before killing the runner, to let it finish. Self-hosted environments are in public beta on Team and Enterprise plans.